Priya maintains a code-search assistant at a logistics firm. When she inspects failed queries, the right function is usually in her vector index, but it ranks around position 40, while she passes only ten chunks to Claude.

Reranking fits this symptom: retrieve a wide candidate set, then let a slower, more accurate model choose the best few. The Claude Cookbook guide "Enhancing RAG with contextual retrieval" (published September 13, 2024) does this in Python. It pulls ten times the needed chunks from its contextual vector database `db`, asks Cohere's `rerank-english-v3.0` for the top `k`, and pauses 0.1 seconds after each call for rate limiting:

```python
co = cohere.Client(os.getenv("COHERE_API_KEY"))
semantic_results = db.search(query, k=k * 10)
documents = [
    f"{res['metadata']['original_content']}\n\nContext: {res['metadata']['contextualized_content']}"
    for res in semantic_results
]
rerank_response = co.rerank(
    model="rerank-english-v3.0", query=query, documents=documents, top_n=k
)
time.sleep(0.1)  # Rate limiting
```

With `k` set to 10, Priya reranks 100 candidates.